Whether an Anthropic service account has been archived can be checked in Terraform by looking at one attribute: if `archived_at` is set, the account is archived. The time the account was created and the time it was last updated are available too, in `created_at` and `updated_at` respectively. A service account is a named non-human identity in the caller's organization, and these three read-only strings belong to the Anthropic Terraform provider's data source `anthropic_service_account`.